**Q: `app_privilege_token` is the one field for the join token in every Zoom Meeting SDK Linux release, correct?**

No. According to the Meeting SDK Linux guide in the Zoom plugin from Anthropic's knowledge-work-plugins repository, the token fields used when joining a meeting vary by SDK version, and you should check whether each one exists in yours. The guide lists three options: `app_privilege_token` takes an OBF token in v5.15+, `onBehalfToken` takes an OBF token in some versions, and `userZAK` takes a ZAK token as an alternative. It shows them commented out, where `params` refers to `join_param.param.withoutloginuserJoin`:

```cpp
// params.app_privilege_token = obf_token;  // v5.15+
// params.onBehalfToken = obf_token;        // Some versions
// params.userZAK = zak_token;              // Alternative
```